A live auction site uses Claude in two ways. Bidders' questions should fail fast so the page can show a fallback answer, while the overnight job that writes lot descriptions should keep trying through temporary errors.

The `maxRetries` option in the Anthropic TypeScript SDK (`@anthropic-ai/sdk`) covers both. It sets how many times the SDK retries a failed request, and its default is 2. Passing it to the constructor sets the default for all requests, and 0 disables retries. Passing it in the second argument of a call configures that request alone.

```typescript
import Anthropic from "@anthropic-ai/sdk";

const client = new Anthropic({ maxRetries: 0 });

await client.messages.create(
  {
    max_tokens: 1024,
    messages: [{ role: "user", content: "Describe a walnut writing desk" }],
    model: "claude-opus-5-6"
  },
  { maxRetries: 5 }
);
```

Bidder questions use the client's setting of no retries, and the description call shown here gets up to five.